**Handover memo: setting up Claude in Microsoft Foundry for a new team**

To: Dana, who is taking over Azure setup
From: Ravi

You asked what the setup involves when a team wants Claude through Microsoft Foundry. Here is the order I follow.

Start with the resource. Foundry has two levels, and the resource is the outer one, where security and billing configuration live. Claude deployments, the model instances that code calls, are created inside it afterward. Go to the Foundry portal (ai.azure.com) and either select a resource or create one. Ask the team which model they want first, because the resource must be in an Azure region where that model is available. If you create a Foundry project, a resource is created along with it.

Write down the resource name. It fills the `{resource}` slot in endpoints such as `https://{resource}.services.ai.azure.com/anthropic/v1/*`.

If the team wants network access restricted, add the resource to a private network, meaning an Azure Virtual Network.

Expect one extra step on the first Claude deployment. The portal shows the Azure Marketplace terms, which you review before selecting an industry. **Agree and Proceed** then accepts the terms and subscribes to the Azure Marketplace offer.

When provisioning completes, collect the connection details. In the new portal, open the deployment from **Build > Models**; its **Details** tab has the **Target URI** (endpoint URL) and **Key** (API key). The key must stay out of version control and public places. If your screen has no such menu, check the **New Foundry** toggle. With it off, the classic layout deploys from **Model catalog** and lists endpoint details in **Models + endpoints**, under **My assets**.